**Q: I'm calling Claude with the OpenAI SDK, pointed at Anthropic's compatibility layer. I set the thinking `type` to `"adaptive"` and got a 400. Did I typo something?**

Your spelling is fine. The OpenAI SDK compatibility layer rejects that value: a thinking `type` of `"adaptive"` returns a 400 error there. Adaptive thinking is the mode in which Claude determines whether and how much to think, and you can't request it with that setting through the compatibility endpoint.

The value belongs to the `thinking` field of the Claude Messages API, where models such as Claude Opus 5.5 and Claude Sonnet 5.5 accept it. To set `"adaptive"` explicitly, call the Messages API. To stay on the OpenAI SDK, choose from the values that the OpenAI SDK compatibility documentation lists as working.